**Q: I heard a Claude model found a way a stolen device could avoid wiping itself. Can you walk me through that one?**

That case comes from Booz Allen's work in Project Glasswing, as Anthropic reported on October 6, 2026. A Claude Mythos-class model found a flaw in code that runs when a device first powers on, before the operating system loads. The code decides whether the device should lock itself or erase its data, using a security key stored on the machine. That key was unprotected, so the operating system could swap in a key controlled by an attacker and feed the machine instructions it would trust. An attacker could hold off the lock-or-erase step indefinitely, keeping a lost, stolen or compromised device fully accessible.